**Q: Can I rely on the exit code to catch a bad `--transform` path when listing or streaming with `ant`?**

You can't. On a list or a stream, the `ant` CLI for the Claude API runs the `--transform` GJSON path against each item. When the path matches nothing in an item, that item is printed in full and the command doesn't fail.

```bash
ant beta:agents list --transform nmae --format jsonl
```

With `name` misspelled like this, you get complete agent objects and no error, so a script should check the shape of what it reads.

The behavior differs when the path runs against a response body, meaning a command that returns one resource or a list command with `--format raw`. In that case a miss prints an error to stderr and exits with code 1.